**Keeping strangers away from the signing service**

A developer at a moving company has written a small web service that signs statements for the firm's quoting agent. A self-hosted Claude Managed Agents server calls this service whenever it needs a short-lived token for the model gateway. The developer wants the service to confirm that a request really comes from the server.

Under the `oauth_exchange` credential supplier, this service is the assertion callback, and the `auth` field inside `inference.credentials.assertion` sets how the server authenticates to it. One form presents a client certificate:

```yaml
auth: { type: mtls, cert_file: /etc/callback/client.pem, key_file: /etc/callback/client.key }
```

The other sends a bearer token that the server reads from a file:

```yaml
auth: { type: bearer_file, token_file: /etc/callback/token }
```

Pick the form that the callback can verify, place the files where the server can read them, and restart the servers.